**If I've already wrapped the vault methods for Claude Managed Agents, can I reuse that wrapper for the credentials inside them?**

Mostly, yes. Credentials are nested under vaults, at `client.beta.vaults.credentials` in Python and TypeScript and `client.Beta.Vaults.Credentials` in Go. They share all six method names with vaults: `create`, `retrieve`, `update`, `list`, `delete` and `archive`.

Your wrapper needs one addition, because credentials have a seventh method that vaults lack:

```
Python / TypeScript:  client.beta.vaults.credentials.mcp_oauth_validate
Go:                   client.Beta.Vaults.Credentials.McpOauthValidate
```

For a Go wrapper, remember that `create` is named `New` and `retrieve` is named `Get` on both resources.